Mistyping a beta name in a Claude API request and sending a real beta value that your organization lacks access to end the same way. Both problems with the `anthropic-beta` header return HTTP 400 with the error type `invalid_request_error` and this message:

```
Unexpected value(s) `<value>` for the `anthropic-beta` header.
```

When debugging it, consider both possibilities: verify that the value exists, and verify that it is enabled for your organization.